**Q: We pushed the HIPAA sample settings and now Claude Code quits at startup for everyone who signs in through claude.ai. I suspect we left the organization placeholder unedited. Would that do it?**

It would. In the HIPAA settings example from the anthropics/claude-code repository, the `forceLoginOrgUUID` key ships with a placeholder, and replacing it with your organization ID is the first numbered step before deployment. Until the value matches, Claude Code exits at startup for every claude.ai sign-in. Open the `managed-settings.json` you deployed, which is your copy of `settings-hipaa.json`, and put your organization's ID in that key. Check the proxy placeholder while you're there, since leaving that unedited also stops Claude Code from starting.